# Worked example: turning an inventory server's tool list into an agent

Suppose an inventory MCP server runs on your internal network and a Claude Managed Agents (beta) agent in a self-hosted sandbox should use it. The first job is to read the server's tool list and declare each entry as a `custom` tool. This Python script does that:

```python
import asyncio
from typing import Any, cast
from anthropic import AsyncAnthropic
from anthropic.types.beta import BetaManagedAgentsCustomToolParams
from mcp import ClientSession, types
from mcp.client.streamable_http import streamable_http_client

MCP_SERVER_URL = "http://mcp.internal.example.com:8000/mcp"


def to_custom_tool(tool: types.Tool) -> BetaManagedAgentsCustomToolParams:
    return {
        "type": "custom",
        "name": tool.name,
        "description": tool.description or tool.name,
        "input_schema": cast(Any, tool.inputSchema),
    }


async def main() -> None:
    async with (
        streamable_http_client(MCP_SERVER_URL) as (read, write, _),
        ClientSession(read, write) as mcp_session,
        AsyncAnthropic() as client,
    ):
        await mcp_session.initialize()
        listed = await mcp_session.list_tools()
        agent = await client.beta.agents.create(
            name="Inventory agent",
            model="claude-opus-5-6",
            tools=[
                {
                    "type": "agent_toolset_20260401",
                    "configs": [
                        {"name": "web_search", "enabled": False},
                        {"name": "web_fetch", "enabled": False},
                    ],
                },
                *[to_custom_tool(tool) for tool in listed.tools],
            ],
        )
        print(agent.id)


asyncio.run(main())
```

The conversion is short because MCP's `name`, `description`, and `inputSchema` correspond one to one with the declaration's `name`, `description`, and `input_schema`. When a tool has no description, its name fills the field.

Four points apply before you run it. The `streamable_http_client` import works from `mcp` 1.24 onward, because that release renamed `streamablehttp_client`. The client authenticates with `ANTHROPIC_API_KEY`, your Claude API key, so the script belongs wherever you create agents and not on the worker host. The single `list_tools()` call is enough only for an unpaginated list; a server that paginates needs every page declared, and the worker has to list those same pages. Finally, `to_custom_tool` sets no `permission_policy`. Custom tools fall back to `always_allow`, unlike the MCP toolset's `always_ask`, so add a policy to each tool.